**A type-check failure on a Managed Agents policy in Python or TypeScript**

On an older Python or TypeScript SDK release, a type checker can reject the Claude Managed Agents setting that enables server-side evaluation of tool calls, because type support begins with the release that introduces it. The API itself takes the value over the wire either way. Python uses a plain dict, TypeScript an object literal and Ruby a hash, each mirroring the JSON. The setting is the `auto` permission policy, shown here in TypeScript:

```typescript
{ permission_policy: { type: "auto" } }
```